**Writing a retry loop that matches the client**

A retry loop written for the Anthropic SDK for TypeScript should not behave differently from the client's own retries, and the repository's CLAUDE.md lists loops that do differ as a common mistake. Two things are asked of the wait between attempts: it is randomized, and it has an upper limit. Contributors get the limit from `backoff` or `Math.min`, and the randomization from `jitter`.